**Zoom Rivet: what is it, exactly?**

As described by the `rivet-sdk` skill in the partner-built Zoom plugin for Claude, Zoom Rivet SDK is a Node.js framework for building the server side of Zoom integrations in JavaScript or TypeScript. It bundles four things: OAuth and token handling, consumption of webhook events, typed wrappers around REST API endpoints, and multi-module server composition, meaning several Rivet modules working in one server. The skill also sums it up as a framework that packages Zoom auth handling, webhook receivers and typed API wrappers together. Official documentation is at https://developers.zoom.us/docs/rivet/.